**How review-reputation ranks quiet customers**

The review-reputation skill in Anthropic's Small Business plugin finds customers who have gone quiet by having Claude measure each one against their own median order interval and then rank them by past value. It rejects sorting by days since last order, because a list ordered by longest gap fills with happy annual customers and one-time buyers. The skill's position is that fifteen names the owner will actually call beat two hundred they won't.